A web developer has worked out her own formula for reading price movements and wants to test a strategy that depends on it. She is comfortable in JavaScript, while a friend on the same project prefers Python. TextToQuant, a Claude marketplace plugin that backtests trading strategies on real market data, lets users author custom indicators and then use them in strategies. Three languages are available for this: Pine Script, JavaScript and Python. She can write her formula as a custom indicator in JavaScript, her friend can write his in Python, and each can use the result in a strategy that TextToQuant backtests from Claude.